Picture a task in which an agent works on an uploaded spreadsheet along with code from two GitHub repositories, and the developer collects the results afterward. Claude Managed Agents covers the spreadsheet with file upload, mount paths and session resources, and the results with listing and downloading of session outputs. The repositories arrive through the `github_repository` resource, for which mounting several repos and rotating tokens are supported.